A backend developer has heard that one agent loop can replace a router and its specialists, and he wants numbers from identical tests before believing it.

The runbook for the Tamberwick Home support-desk example, in Anthropic's single-agent-loop-kit GitHub repository, gives him that comparison. It runs the original router system and the finished single-loop agent in `single_loop/` against the same eval of nineteen end-to-end tasks, then compares the two. From `examples/support-desk` he runs:

```bash
python3 evals/run_eval.py --variant baseline --reps 2
python3 evals/run_eval.py --variant single --app single_loop --reps 2
python3 ../../skill/scripts/compare.py .claude/hillclimb/support-desk baseline single
```

He skips the first line if he already ran the baseline earlier in the runbook. The second points the runner at the single loop with `--app single_loop` and uses the same two reps. Live runs spend real tokens: one pass over the tasks is around a hundred model calls.